**Q: I'm writing an on-call runbook. Can I just put "429 = we sent too many requests" for the Claude API?**

That line would be incomplete. A 429 (`rate_limit_error`) has three kinds of cause:

- A per-minute limit was exceeded: requests (RPM), input tokens (ITPM) or output tokens (OTPM).
- The usage tier's monthly spend cap was reached. Retries fail until access resumes.
- On Claude Opus 5.6 and Claude Sonnet 5.6, the organization used up its share of time for compiling JSON output schemas (error code `schema_compilation_rate_limit_exceeded`). On Amazon Bedrock and Vertex AI this case arrives as a 529 instead.

Give each cause its own runbook entry, because retrying resolves only some of them.